A vector length of 1024 was the result for Voyage AI's `voyage-2` embedding model in the March 14, 2024 Claude Cookbook notebook that builds a Claude RAG (retrieval-augmented generation) agent with LangChain v1 in Python. Creating the Pinecone index requires this dimensionality, and the notebook measures it by creating one embedding and counting its values. The method used is `embed_documents` on `embed`, a LangChain `VoyageEmbeddings` object, called with a one-item list:

```python
vec = embed.embed_documents(["ello"])
len(vec[0])
```

The same expression is then supplied at index creation as `dimension=len(vec[0])`.